Hiro, a freelance developer, rejects outdated clients on his Model Context Protocol (MCP) server with a plain text message of his own wording. Client authors complain that their code cannot parse it to work out which versions would succeed.

SEP-2575, an MCP proposal created on 2025-06-18, defines a structured error that this rejection MUST follow:

```ts
export const UNSUPPORTED_PROTOCOL_VERSION = -32022;

export interface UnsupportedProtocolVersionError extends Omit<
  JSONRPCErrorResponse,
  "error"
> {
  error: Error & {
    code: typeof UNSUPPORTED_PROTOCOL_VERSION;
    data: {
      supported: string[];
      requested: string;
    };
  };
}
```

Hiro sets the code to `-32022`, fills `supported` with the protocol versions his server accepts, and puts the version the client asked for in `requested`. On HTTP he sends it with status `400 Bad Request`. SEP-2575 is a Final, historical record, and the current MCP specification takes precedence.